A customer research analyst has several thousand survey comments in a Google Sheet, one per row, and each needs a topic label before a meeting that afternoon. She wants to know how quickly an AI tool could work through them.

The Claude marketplace listing for the Autosheet plugin gives a figure. According to the listing, Autosheet performs row-by-row bulk processing with AI at up to 1,000 rows per minute. The number is stated as an upper limit, so she should treat it as a maximum rate and not a guaranteed one. Classifying large datasets, which is what her labeling job amounts to, is one of the uses the listing names for this bulk processing.

To run it, she gives Claude the Google Sheets URL or ID and a prompt describing the labels she wants. Autosheet launches an agent on the spreadsheet and returns the result.